Looking over a week of automated supplier briefs, an operations lead notices a pattern. Every run uses all its allowed rounds, and the checker's complaint is the same kind each time: a citation does not hold up. Her first instinct is to allow more rounds.

In Outcomes, the Claude Managed Agents beta feature (`managed-agents-2026-04-01`) where a grader agent checks a writer agent's work against a rubric, this pattern has a specific meaning. When every run hits the `max_iterations` cap and the grader finds the same kind of issue each time, the writer can't act on the feedback, and she is paying for iterations that don't converge.

The grader's explanation is the writer's only signal, and the rubric is the only lever on the grader. She should look there first, asking in the rubric for one bullet per failure that says what is wrong and what to do.